After a rebrand, Kwame, a communications lead at a logistics firm, wants fresh voice rules. He would also like to compare them with the earlier version, and he worries that regenerating will overwrite it.

The guideline-generation skill in Tribe AI's Brand Voice plugin keeps the earlier file. Before saving, the skill has Claude check whether guidelines already exist at `.claude/brand-voice-guidelines.md` in the user's working folder. If they do, Claude is told to archive the previous version by renaming it in the same directory, using today's date:

```
brand-voice-guidelines-YYYY-MM-DD.md
```

Only then are the new guidelines written to `.claude/brand-voice-guidelines.md`. The date in the archived name is the day of the rename, not the day the old guidelines were first generated. Kwame ends up with both files side by side in the `.claude` directory, with the current version under the standard name.